# Design note: mail and calendar content in Claude for Outlook telemetry

When an organization sends Claude for Outlook telemetry to its own OpenTelemetry collector, tool inputs and outputs can hold mail and calendar content. That content can include the names, email addresses, and emails of people other than the user. A tool input is what Claude passes to a tool, and a tool output is what the tool returns.

## What Claude reads (tool outputs)

- Emails, attachments, and calendar entries that Claude reads with a tool, together with the names and email addresses of senders, recipients, and attendees.
- Other people's free and busy times, when Claude looks for a meeting time. Where a person's calendar sharing lets the user see meeting titles, the collector can receive those titles as well.

## What Claude writes (tool inputs)

- Drafted emails: the body, plus any recipients and subject that Claude sets.
- Drafted meeting invitations: title, attendees, time, location, and body.
- Notes that Claude saves to its scratchpad. The add-in keeps these on the user's device for later conversations, and they can name other people and give their email addresses.

## How Microsoft Graph consent changes the reach

The range of items that the add-in's own tools can read depends on Microsoft Graph consent. Without consent, they read the email or event that the user has open. With consent, they can read mail and calendar entries from anywhere in the user's own mailbox and calendar, and can look up other people's free and busy times.

A collector delivered by an administrator-managed settings document receives tool inputs only with the tool inputs category selected, and tool outputs only with the tool outputs category selected and traces on.